**Questions and answers: Utkarsh Saxena on the Adalat AI chatbot**

*Who is Utkarsh Saxena, and which chatbot was he discussing?*
Saxena is the co-founder and CEO of Adalat AI, a legal-tech nonprofit. In Anthropic's Adalat AI case study, he discussed the nonprofit's national case information helpline for India, a WhatsApp chatbot built on the Claude API that lets litigants look up their court cases and read orders in summarized, translated form.

*What surprised early users?*
The channel surprised them. Feedback in the early period was strong, and Saxena said that users were "very surprised that this is accessible on WhatsApp." More than 500 million people in India already use WhatsApp daily, according to the case study.

*What did he call transformative?*
He pointed to a combination of things: chatting on WhatsApp, receiving the actual court document, and then having it translated and summarized. That idea, in his words, "has been transformative."

*Which languages were involved?*
Users could choose English, Hindi, Kannada or Malayalam at the time. Adalat AI's plan was to reach 10 or more Indian languages.

*Did he expect the approach to work beyond India?*
He did, on one condition. Saxena said the model is replicable across the Global South if the chatbot proves itself in India.

*What role did he see for Anthropic in that growth?*
Saxena said that the Anthropic partnership "could scale with us into common-law jurisdictions serving over two billion people." He described this as something that could happen, and the case study does not report it as completed.